**Decision guide: which question goes to which tool in Contract-Factory — Sociétés & SIREN**

The Contract-Factory — Sociétés & SIREN plugin for Claude answers questions about French companies through five tools: `check_name_availability`, `get_company`, `get_dirigeant_companies`, `get_etablissements` and `search_company`. Its marketplace listing names the tools and describes the plugin's abilities separately, so the pairings below follow from the tool names.

**You have a company's name or its SIREN number and want to find the company.** The plugin can search on either input. The tool whose name matches is `search_company`.

**You want the details of one company.** Ask for its full profile, which matches `get_company`. The profile holds the directors, share capital, legal form, legal name, registered office, APE/NAF activity code, and the status, which is either active or struck off.

**You want a company's establishments.** The plugin can list them along with their SIRET numbers, the numbers that accompany establishments. The French word for establishments, "établissements", appears in `get_etablissements`.

**You are starting from a person and not from a company.** The plugin can find every company that the person manages. "Dirigeant", the singular of the French listing's word for directors, points to `get_dirigeant_companies`.

**The company does not exist yet.** Someone about to incorporate in France can have the plugin check whether the intended company name is already taken, the task that `check_name_availability` is named for.

The first four cases concern companies that already have records, and the fifth tests a proposed name before incorporation.